**Connectors in Claude: what they are and how far they reach**

A connector is a link between Claude and an outside app or service. Through it, Claude can retrieve a person's data and act inside the service: it can create an issue in Linear, send a message in Slack or search files in Google Drive. Because connecting a service gives Claude permission to read and potentially modify data there, within the limits of the account's permissions, a person should connect only services they trust and actually need.

The reach of a connector is set by the connected service. Claude inherits each person's permissions from that service, so a file, channel or record that someone can't open in the original system stays out of reach in Claude too. One exception exists: a custom connector that uses a shared credential reaches whatever that credential can access.

Connectors work across Claude, Claude Desktop, Claude Code and the API, where they run through the MCP Connector. Web connectors are available to all users on Claude, Cowork, Claude Desktop and Claude Mobile (iOS and Android). Desktop extensions are available to all users on Claude Desktop.

Available connectors are listed in the Connectors Directory, which opens on Claude, Claude Desktop and Claude for iOS/Android. Each connector has a page there covering its use cases, its read/write capabilities and its availability. The directory is not the only route, since users can add custom connectors or connect to any service that supports MCP.

After an app is connected, it doesn't have to be named in every request. Claude can bring the app into a conversation by itself when it fits what the person is asking for.